**Older messages and customer-managed keys behind persistent read failures**

On Claude Platform on AWS, a flagged message that predates the workspace's use of its safety data bucket may fail again and again when read through the Safety Cases API. The status in that case is 503. More generally, a workspace with a customer-managed key should have that key checked whenever a flagged message read keeps returning 503. If the read still doesn't succeed, use a different way to investigate the message.